If Claude Code still responds for a member some minutes after their Claude Enterprise organization signed them out, that can be within the expected window. An OAuth token issued for the organization almost always dies at once, yet it can last up to an hour. Once it stops, the app holding it needs a fresh sign-in, and that applies equally to third-party apps. This timing belongs to the Admin API's member sign-out, `POST /v1/organizations/users/{user_id}/sign_out`, which is in beta.